`memory_version_id` is a read-only attribute of the Anthropic Terraform provider's `anthropic_beta_memory` resource. Its value, of the form `memver_...`, identifies the memory version that holds the memory's current content. Memory versions carry no flag marking the latest one, so the way to find it is to compare each version's ID with this field.